Writing one prompt just for technical tickets and another just for general inquiries lets each prompt focus on its own context, which can make Claude's labels more accurate and more nuanced. The tradeoff is time, because sending a ticket through several classifiers can raise latency. Anthropic therefore recommends implementing the design with Haiku, the fastest model. This design, with a separate prompt possible for each parent path in a tree of intents, is hierarchical ticket classification.